A close-out note found only once in the maintenance history is treated as evidence about its asset and gets cited. A failure that repeats across sibling machines, meaning assets of one model, is also citable, but as a fleet pattern for that model and with its work orders named. Both rulings come out of the template check that the Claude for Manufacturing breakdown-diagnosis skill runs before citing notes, which separately bars text repeated across different makes from serving as a machine's evidence.